The Calendly listing in the Claude marketplace includes two tools for routing forms:

```
routing_forms-list_routing_forms
routing_forms-get_routing_form
```

Both carry the `routing_forms-` prefix. The first name describes a list action over routing forms in the plural, and the second describes a get action for a single routing form. They sit in the same tool list as Calendly's tools for Event Types, meetings and availability.